Forty client companies send Claude API requests through a catering-order app's single workspace. About half of them qualify to have their data go unretained, and the developer asks how to offer that to this half alone.

The option is zero data retention (ZDR), and on the models that the company's Platform Zero Data Retention terms cover, it calls for two separate streams of traffic. The clients are "end customers." One is eligible when it has a direct agreement with the app's company and meets Anthropic's eligibility criteria. Requests for eligible end customers go through a workspace with ZDR. Requests for all other end customers go through a separate workspace with 30-day retention, because those customers must stay on standard data retention for these models.

An organization admin creates both workspaces, and neither group should use the Default Workspace. Separating by workspace requires Legacy ZDR.